A long-lived branch can carry review instructions of its own. If a qualifying ruleset protects it, pull requests that target it are reviewed against the copy stored on that branch: the root instruction file, whatever it pulls in with `@` lines, and most subdirectory files, apart from those under names such as `tests`. Code Review in Claude Code selects the base branch's `REVIEW.md` in this way for any non-default target that a ruleset protects.